Anthropic's agreement with the General Services Administration (GSA), announced on October 27, 2026, gave government agencies 40% off Claude. The discount covered three offerings: Claude Enterprise, Claude for Government, and the Claude API. Anthropic presented the arrangement as a new GSA agreement for its government partners, and it published the news under the headline "A new GSA agreement gives government partners 40% off Claude."